# Decision guide: choosing how to run Claude Code with a screen reader

Claude Code can produce screen-reader-friendly text in more than one way. The right choice depends on whether you want a conversation, a script, or a look at background work.

**You want an interactive conversation.** Use screen reader mode, which replaces boxes, animations, and in-place redraws with labeled lines. Having VoiceOver or NVDA running is not enough, because the mode never activates by itself. Pick an opt-in by frequency of use:

| How often | What to do |
| :- | :- |
| One session | Run `claude --ax-screen-reader` |
| Sessions from one shell | Set `CLAUDE_AX_SCREEN_READER` to `1` |
| Every session on the machine | Add `"axScreenReader": true` to your user settings file |

A project's `.claude/settings.json` or `.claude/settings.local.json` can't turn the mode on. Over SSH, set the variable or setting on the remote machine where Claude Code runs.

**You want to script Claude Code.** Non-interactive mode, started with the `-p` flag, is still an option. Its output is plain text to begin with, and screen reader mode leaves it unchanged.

**You want to attach to a background session.** Expect different behavior here even with screen reader mode on. Both `claude attach` and attaching from agent view move you into the terminal's alternate screen, as with other attached sessions, and that screen lacks native scrollback. Learn the exits before you go in: Left Arrow returns you when the prompt is empty, and Ctrl+Z does so if a dialog holds focus.